**A verdict that code can read**

Sofia automates help-centre articles for a furniture retailer. Her reviewing Claude call answers in free prose, and her Python script hunts for phrases such as "looks fine" to decide whether to stop revising. The guesswork often fails.

The Claude Cookbook's evaluator-optimizer recipe (December 2024), in which one LLM call drafts and another evaluates in a loop, gives the evaluator a fixed output format in its example prompt:

```
<evaluation>PASS, NEEDS_IMPROVEMENT, or FAIL</evaluation>
<feedback>
What needs improvement and why.
</feedback>
```

The `<evaluation>` tag holds one of three verdicts: PASS, NEEDS_IMPROVEMENT or FAIL. The `<feedback>` tag that follows explains what needs improvement and why. The recipe's `extract_xml` helper, imported from `util`, reads each tag by name:

```python
evaluation = extract_xml(response, "evaluation")
feedback = extract_xml(response, "feedback")
```

Sofia's script can then stop when `evaluation == "PASS"` and otherwise send the feedback to the drafting call.